A `serverName` entry in Claude Code's `deniedMcpServers` setting, the denylist for MCP servers, can hold the display name of a claude.ai connector, such as `"claude.ai Slack"`. This lets you block connectors one by one. The alternative, `disableClaudeAiConnectors`, turns off all the connectors that Claude Code fetches itself.

```json
{
  "deniedMcpServers": [
    { "serverName": "claude.ai Slack" }
  ]
}
```